**The stable and beta Files namespaces, by role**

`client.files` and `client.beta.files` are the two places where the Anthropic Python SDK exposes the Files API, and the other SDKs have equivalent pairs. The stable namespace, `client.files`, handles regular work such as uploading, listing, downloading and deleting:

```python
file_content = client.files.download(file_id)
```

The beta namespace, `client.beta.files`, is reserved for Files features that are still in beta. A call there also passes the feature's beta name, which Python takes in `betas`.